Twelve tools, ten with a `get_` prefix and two with a `list_` prefix, come with a Claude marketplace plugin for investment firms. The two listing tools are `list_investors` and `list_portfolio_companies`. The other ten are `get_investor`, `get_portfolio_company`, `get_fund_performance`, `get_capital_activity`, `get_management_fees`, `get_chart_of_accounts`, `get_profit_and_loss`, `get_kpi_values`, `get_kpi_collection_status` and `get_user_context`. This tool set belongs to Hanover Park, the plugin that links Claude to a user's data in Hanover Park.